Appliance manuals arrive as PDF files, and a home-repair app needs to crop out each wiring table. The developer sends the files to Claude whole, receives boxes, and finds no scale factor that consistently places them on the page.

With PDF support in the Claude API, pages are rasterized (converted to pixel images) on the server, at dimensions the developer doesn't control. Coordinates returned for those images can't be reliably mapped back onto the page.

The working method moves rasterization into the app. Render each page to an image locally, then pre-resize it to the size Claude would process on the model's resolution tier: within 1,568 px per edge and 1,568 visual tokens on the standard tier, or 2,576 px and 4,784 tokens on the high-resolution tier. Upload that image and request pixel coordinates, which then match it one-to-one.